Git worktrees became selectable while writing a task in Claude Code's agent view (research preview) with v2.1.203, as long as they are registered to the repository agent view was launched from and sit inside its directory tree. They appear after you type `@` in the dispatch input. That version also preserved what you typed when you entered a command agent view doesn't support, so the text stayed in the field.